**How task length changes the value of Claude cost levers**

Some levers on the Claude API pay in proportion to how long a conversation runs, and others ignore length entirely.

*Prompt caching gains with turn count.* An agentic task by default resends its system prompt, tool definitions and history on every turn, so the first turn of a 40-turn task goes out 40 times and cost rises roughly quadratically. Caching leaves the resending in place while making each resend faster to process and a tenth of the cost or less. Short loops re-read little and save less. In Anthropic's internal, directional pricing at default effort, skipping the cache multiplied cost by 1.7 for Claude Haiku 5.5 on short Claude Managed Agents sessions. The multiple on SWE-bench Pro was 3.1 for Claude Sonnet 5.5 and 3.3 for Claude Opus 5.5, and it reached 7.3 for a small bug-triage agent on Claude Sonnet 5.5.

*Compaction matters once prompts get large.* On the Messages API, Claude Haiku 5.5 charges 5 times as much for every token of a request whose prompt exceeds 100,000 tokens, counting cache reads and writes. With 10,000-token turns in Anthropic's internal test, setting threshold compaction's `trigger` to 90,000 instead of the default 150,000 cut cost per request by 70%.

*Context editing did not pay at either length.* Although it is a token-hygiene lever, it cost more than it saved on the short measured run and made no difference on the long one.

*Batch processing depends on the deadline.* Its 50% discount is paid for in latency and fits work that can wait up to 24 hours. Like caching, token hygiene and a prompt audit against the current model, it leaves output quality intact.